A sheet-music cataloging company sells one build of its software to customers who each pick where Claude runs. Its largest Messages request is 31 MB, and the support team needs to know which deployments can take it.

The ceiling depends on the platform:

- First-party Claude API: 128 MB for Messages and Token Counting, so it fits.
- Claude Platform on AWS, Claude Models on Google Cloud (Anthropic managed), and Microsoft Foundry: 32 MB for Messages and Token Counting, so it narrowly fits.
- Claude Models on Google Cloud (Google managed): 30 MB, so it is too large.
- Amazon Bedrock: 20 MB, so it is too large.

A request tested only against the first-party API can therefore exceed a customer's limit. The software should hold its size cap as a per-platform setting, filled in from each platform's documentation, which has the current values.